# Pull Request Comments: Early Tool Execution in a Claude API Meal-Planning Agent

The change under review is Python-style pseudocode for a streaming agent loop on the Claude API. All function names belong to the application.

```python
first_turn = [question, load_pantry(user), load_preferences(user)]

def on_content_block_stop(call):
    started[call] = start_tool(call)

def on_response_end(stop_reason):
    for call in started:
        send_user_message("Here you go", started[call].result())
```

**Line 1.** This is prefetching: the predictable opening tool calls run before the first model call, and their results go into the first user turn. The approach fits, but those results add input tokens to all remaining calls. Please report the slow tail along with the typical wait. The first call may now think before producing output, and users watch this screen, so measure time to first visible output too.

**`on_content_block_stop`.** Each streamed tool call ends with its own `content_block_stop` event, and starting a tool there is a deliberate exception to the rule of checking the stop reason first. The exception covers independent, read-only tools only, and this handler would also launch the tool that places grocery orders. Filter for read-only tools, and validate the parsed input against the tool's schema before starting one.

**`on_response_end`, stop reason.** The argument is never read. If the response ends with anything other than `tool_use`, discard the early results.

**`on_response_end`, messages.** The loop sends one message per tool, with text in front. Collect the results of all the concurrent calls into a single user message, and place them before any text.